**IntelliSense shows no effort option on the request**

*New to the Claude API here. A tutorial says you can tell the model how much effort to spend, but typing inside my `MessageCreateParams` initializer in Visual Studio offers nothing with that name. Is my package broken?*

Your package is fine. The Claude C# SDK keeps effort one level down, inside the request's `OutputConfig` object, so it never appears among the top-level properties:

```csharp
var response = await client.Messages.Create(new MessageCreateParams
{
    Model = "claude-opus-5-6",
    MaxTokens = 4096,
    OutputConfig = new OutputConfig { Effort = Effort.Low },
    Messages = [new UserMessageParam { Content = "Hello" }],
});
```

The levels to choose from are `Effort.Low`, `Effort.Medium`, `Effort.High` and `Effort.Max`. Once your cursor is inside the `OutputConfig` initializer, the `Effort` property is there to set.